**I'm new to testing Claude Code mods. Is there a way to configure one specific test, like giving it longer to run or changing my mod's settings?**

Yes. `test()` from `claude-code/testing` accepts an object between the test's name and its body:

```typescript
test(name, { timeoutMs, options }, body)
```

The `timeoutMs` field gives the test more time. It is measured in milliseconds and defaults to 5000. The `options` field sets the mod's configuration, meaning the `userConfig` values that the mod's `register(on, options)` function receives. The object also accepts a `plugins` array, which is used when you test a policy mod.

A test with no special needs leaves the object out and is written as `test(name, body)`. Either form runs from your shell with `claude plugin test`.